A florist's order-message assistant reaches Claude through Bedrock from a nightly batch job and an asynchronous web handler. It has always worked, though the developer cannot say how the clients chose their region. That uncertainty needs resolving before the `anthropic` Python SDK goes from 0.x to 1.x.

Bedrock clients may rely on the old region fallback of 0.x, so the upgrade reviews every place where one is created:

```bash
rg -n -F "AnthropicBedrock(" src/
```

This fixed-string search matches both `AnthropicBedrock(` and `AsyncAnthropicBedrock(`, since the second name contains the first. Each hit is added to the checklist and inspected for dependence on that fallback, including hits in tests, README snippets and notebooks inside the scope. The install extra is not part of the change: `anthropic[bedrock]` stays the same in 1.x.